**Q: I volunteer in legal aid, and someone mentioned that Claude for Legal's gallery of interactive tools has access-to-justice ones. I took that to mean nonprofits built all of them. Did they?**

Not all of them. Anthropic's changelog says the Claude for Legal gallery holds nine access-to-justice artifacts, and five of those nine were built by nonprofit and public interest organizations. Artifact is the term for the interactive tools in the gallery, such as trackers and dashboards for specific legal tasks. The nine access-to-justice artifacts are in the same gallery as tools such as Cite check and Tabular review and the artifacts built by legal tech companies and law firms.